"Web fetch is not enabled" is the substance of a 400 `invalid_request_error` that the Claude Messages API can return for a request carrying the `web_fetch` tool. The cause lies in an organization setting: an admin has switched web fetch off. That switch is in the Claude Console, on the Capabilities page (platform.claude.com/settings/capabilities).